**Our SPIRE agent has no `-output` option. I assumed `fetch jwt` would still print JSON that I could pipe to jq, but jq chokes.**

Without the `-output` flag, `spire-agent api fetch jwt` prints a labeled block, and that block is not JSON. Use `awk` on the default output to pull out the line holding the JWT-SVID, SPIRE's signed workload token:

```bash
spire-agent api fetch jwt \
  -audience https://api.anthropic.com \
  -socketPath /run/spire/sockets/agent.sock \
 | awk '/^[[:space:]]*eyJ/{print $1; exit}'
```

The pattern picks the first line that begins with `eyJ` after any leading whitespace, prints that token and stops. You can then decode its payload and check `iss`, `sub` and `aud` against your Claude API Workload Identity Federation setup.